**Which file do I edit so Compose uses my mirrored tunnel images?**

*I run the Claude Enterprise MCP tunnel stack with Docker Compose and assumed that `config/mcp-proxy.yaml` has an image setting.*

It has none. That file holds the settings of `mcp-proxy`, such as `routes` and `log_level`, and the proxy doesn't start when its configuration contains an unrecognized key. The images are chosen in `.env`, through two variables: `PROXY_IMAGE` and `TUNNEL_CLIENT_IMAGE`. Set both to the copies in your private registry.

Those copies should come from a release that you verified at the public addresses and then copied by digest, using a tool such as `crane copy`. On an install that is already running, apply the change after editing `.env`. Copy the new images ahead of every upgrade.